**Backoff, jitter and an attempt cap**

Jittered backoff with capped attempts is how an eval harness should handle transient Claude API errors such as 429 and 529. The harness waits before trying again, varies that wait randomly (the jitter), and stops after a limited number of attempts. The policy to avoid is retrying with zero delay, which is worse than no retry at all: cost multiplies invisibly, and one 429 can end in a torn-down batch.